Everything at a school-timetabling startup runs in the default workspace of its Claude API organization, which has a legacy zero data retention (Legacy ZDR) arrangement. One new experiment needs Claude Fable 5.1, and the developer plans to enable storage right there, expecting it to touch only that experiment.

The setting reaches further in two ways. Enabling 30-day retention, which Covered Models such as Claude Fable 5.1 require unless an organization qualifies for zero data retention with them, covers a workspace's requests to every model. In the default workspace, it can also cover people who never picked a workspace: some apps let users sign in with a Claude Console account without choosing one, and their requests fall back to the default.

To avoid retaining those requests, the developer should enable 30-day retention on a different workspace and run the experiment there. The remaining workspaces keep Legacy ZDR.